**Allow once and Always allow**

**Allow once** and **Always allow** are answers to the site approval question in the built-in browser of Claude Desktop on third-party (3P). The app asks this question for each site in any permission mode other than Auto mode and bypass permissions mode. **Allow once** covers that page. **Always allow** saves the site on the device until the user revokes it in **Settings**. After an approval, Claude can read and interact with the site's pages as the user sees them, including pages behind the user's sign-in on that site.